On the line directly after it submits two hundred trivia segues to Claude as one job, a community radio station's C# tool tries to read the answers. The volunteer who wrote it wonders what belongs between those two steps.

A polling loop belongs there. With the Message Batches API in the Anthropic C# SDK, results are not read right after `client.Messages.Batches.Create` returns. The batch object has a `ProcessingStatus`, and the program waits until that value is `"ended"`:

```csharp
while (batch.ProcessingStatus != "ended")
{
    await Task.Delay(TimeSpan.FromSeconds(60));
    batch = await client.Messages.Batches.Retrieve(batch.ID);
}
```

Every pass does two things. It sleeps for 60 seconds with `Task.Delay`, and it then fetches the batch again with `Retrieve`, assigning the fresh copy back to `batch` so that the loop condition tests the current status. Once the loop exits, the tool reads the segues with `client.Messages.Batches.ResultsStreaming(batch.ID)`.